**How to skip, pause and resume the corporate-legal setup interview**

These steps apply to `/corporate-legal:cold-start-interview`, the setup skill of the corporate-legal plugin in Anthropic's claude-for-legal repository.

1. **Take your time on longer questions.** Some prompts need typing or an upload, such as a prior issues memo, board minutes, consent precedent or an org chart. The skill instructs Claude to say "This one needs a typed answer — I'll wait" and to hold the next question until you respond.

2. **Supply or defer an upload.** You can paste the contents, share a file path or say "skip for now." A skip is flagged as a gap in your practice profile so that you can fill it later.

3. **Stop partway if needed.** Say "pause," "stop" or "let me come back to this." Claude is then to save a partial configuration to `~/.claude/plugins/config/claude-for-legal/corporate-legal/CLAUDE.md` with this comment at the top:

```
<!-- SETUP PAUSED AT: [section name] — run /corporate-legal:cold-start-interview to resume -->
```

Unanswered fields receive `[PENDING]` markers, which are distinct from `[PLACEHOLDER]` markers.

4. **Resume.** Run the same command again. On finding the paused configuration, Claude is to name the section where you stopped and offer to continue or start over. Questions you already answered should not be asked again.

5. **Settle open items.** Before the practice profile is written, Claude is to list every question that was skipped or answered with a placeholder, especially the seed documents (your uploaded samples) for each active module. You choose whether to fill them now or leave them. The skill forbids silent gaps, so each placeholder should reflect your deliberate choice to skip.